# Questions and Answers on Creating Objects With the PagerDuty API

The answers draw on the endpoint reference of the `pagerduty-api` skill, part of the PagerDuty plugin in Anthropic's `claude-tag-plugins` repository.

**How is an OAuth user token sent?**
It goes in the header as `Authorization: Bearer <token>`, replacing the `Token token=` form. Nothing else about the request changes.

**Which call opens an incident, and what header must it carry?**
`POST /incidents` opens one, and it requires `From:`.

**What goes in the incident body?**
A top-level `incident` object has `"type":"incident"`, `title`, `urgency` and `incident_key`. The text lives in a nested `body` object of type `incident_body`, under `details`.

**How does a new incident point at other objects?**
It uses references, each made of an `id` and a `type`.

| Field | Reference type |
|---|---|
| `service` | `service_reference` |
| `priority` | `priority_reference` |
| `escalation_policy` | `escalation_policy_reference` |
| `assignments[].assignee` | `user_reference` |

**How is a service created?**
`POST /services` takes a `service` object with `"type":"service"`, `name`, `description`, `escalation_policy`, `incident_urgency_rule`, `auto_resolve_timeout` and `acknowledgement_timeout`. The documented body also sets `"alert_creation":"create_alerts_and_incidents"`.

**What do the two create bodies have in common?**
Each wraps its fields in an object named after the resource, repeats that name as `type`, and has an `escalation_policy` field.

**How can existing services be found before creating an incident?**
`GET /services` lists them, with the parameters `query`, `team_ids[]`, `include[]` and `sort_by`. Once an ID is known, `/services/{id}` supports GET, PUT and DELETE.